**Interview questions on the Claude Managed Agents session tool runner, with model answers**

The session tool runner is a component of the Python, TypeScript and Go SDKs. It executes custom tools, the tools that your application runs on the agent's behalf.

**"A report-building tool takes ten minutes. Can the runner serve it?"**
Ten minutes is 600 seconds, and the runner gives a call 325. Go clients can change that with `ToolTimeout`. For a client that real users depend on, longer calls are a reason to start from the reference custom tool loop.

**"When is the runner the recommended choice for such a client?"**
When no call needs approval. Tools with the `auto` or `always_ask` policy point to the reference loop, as does a language outside the three SDKs. A session that starts workflow runs needs a loop that follows runs.

**"Which tools do you hand to the runner?"**
All the custom tools that this client answers. On a cloud environment the agent toolset (`agent_toolset_20260401`, with `bash`, `write` and the other built-ins) stays out. If the runner had it, commands meant for the sandbox would also run on the machine that hosts the client.

**"Three subagents call your tools, and the calls seem to wait in line. Why?"**
The runner handles one call at a time. With subagents or async tools, increase `max_concurrent_calls`, provided that the tools can overlap.

**"The process crashes in the middle of a call. What follows?"**
The tool that was running is executed again, so each tool must be safe to repeat.